Consider a Claude API workload that can wait for its results and also sends the same context repeatedly. Its developer does not have to choose one price reduction over the other. Non-urgent work qualifies for the Batch API, repeated context benefits from prompt caching, and the two discounts can be combined, costing significantly less than standard calls. The combination is unavailable in Claude Managed Agents sessions, which are stateful and interactive and receive no batch discount.